Designers at an advertising agency use Macs, finance uses Windows, and the same local tool lives at a different path on each. The administrator has been keeping separate configuration copies per group.

One entry is enough in Claude Desktop on 3P. An entry in `managedMcpServers`, the managed list of MCP servers, can hold a `platformOverrides` object with `win32` (Windows), `darwin` (macOS) and `linux`. On that operating system, each setting replaces the entry's own, and a setting left out keeps the entry's value:

```json
"command": "C:\\Tools\\assets.exe",
"args": ["--readonly"],
"platformOverrides": {
  "darwin": { "command": "/opt/tools/assets" }
}
```

Macs get their own `command` and keep `args`. Lists and maps are replaced, not merged, so an `args` override must repeat `--readonly` to keep it. A mistake under any operating system drops the server on all of them. Older versions ignore `platformOverrides`, so keep the Windows values in the entry until all devices are updated.